A second-year associate has been told to gather materials for a brief but doesn't know what each part will need.

The brief-section-drafter skill in Anthropic's claude-for-legal GitHub repository starts its workflow by asking which brief section is wanted, and lists four with their inputs:

| Part of the brief | What it does | Inputs needed |
|---|---|---|
| Statement of facts | Tells the story in the client's frame, cited to the record | Chronology, key documents, deposition cites |
| Standard of review | Sets the bar the court applies | Procedural posture |
| Argument | Makes the legal case | Issue, authorities, facts |
| Conclusion | Asks for relief | What the client wants |

If the partner asked for the statement of facts, the associate should pull the chronology, key documents and deposition cites. For the standard of review, the needed input is the procedural posture.